**Screenshot downscaling**

Screenshot downscaling is an automatic step in Claude Code computer use, the feature that lets Claude see and operate apps on a Mac. Before a large screenshot is sent to the model, Claude Code reduces its size. Small text or controls may become too small for Claude to read afterward. The remedy is to increase their size in the app that Claude is working with. In the CLI, computer use requires macOS 14 or later and is available on Pro, Max, and Ultra plans, and as a public beta on Team and Enterprise plans.